**Inherited some Java code containing `BetaLimitedNetworkParams` and two `allow…` calls. What am I looking at?**

That class, from `com.anthropic.models.beta.environments` in the Anthropic Java SDK, configures limited networking for a Claude Managed Agents cloud environment. The two builder calls each grant one kind of access: `.allowPackageManagers(true)` permits package managers, and `.allowMcpServers(true)` permits MCP servers.

```java
var config = BetaCloudConfigParams.builder()
    .networking(BetaLimitedNetworkParams.builder()
        .allowPackageManagers(true)
        .allowMcpServers(true)
        .build())
    .build();
```

As the snippet shows, the object is the argument to `.networking(...)` on `BetaCloudConfigParams`. That cloud config then goes into `.config(...)` on `EnvironmentCreateParams`, which the beta call `client.beta().environments().create(...)` accepts.